**I assume I need a Fiverr account before the Fiverr MCP will do anything at all in Claude. Correct?**

No, that assumption is mistaken. Three activities in Fiverr's MCP are available to everyone: browsing, evaluating freelance talent, and talking to Mira, who is Fiverr's AI headhunter. The account question comes up at a later point. When you submit a project brief through Mira, you may be required to sign in to a Fiverr account. Fiverr's listing in the Claude marketplace words this as "may require", so the sign-in is a possibility at that step.